**Q: Which token issuers does the Claude Tag gateway sample trust, and how do I change that?**

By default, the Claude Tag custom gateway sample (GitHub repository anthropics/claude-tag-wif-gateway-sample) accepts identity tokens from one issuer only: `https://identity.anthropic.com/agents`. The issuer is the party a token names in its `iss` claim.

Two environment variables change this. `CLAUDE_TAG_ISSUER` sets a different single issuer. `CLAUDE_TAG_ISSUERS` accepts several and holds a comma-separated list of every issuer to accept. When both are set, the plural `CLAUDE_TAG_ISSUERS` takes precedence. With Docker, pass the variable on the `docker run` line:

```bash
docker run -p 8000:8000 \
  -v "$PWD/config.yaml:/app/config.yaml:ro" \
  -e EXAMPLE_API_TOKEN=... \
  -e CLAUDE_TAG_ISSUERS=... \
  claude-tag-gateway-sample
```